**Claude Desktop readiness check**

The readiness check is a small standalone program for Claude Desktop on third-party (3P), which is the standard Claude Desktop app plus a managed configuration that turns on third-party inference mode. Run before the app is installed, it confirms whether a device can run Claude's virtual machine, which Claude Desktop runs on the device for tasks, where Claude works with the user's files and tools. The program needs no installation of its own, and the person running it doesn't have to sign in.